**Q: I want to log the scripts that my agent writes in a Claude Managed Agents session with async tools. Which event carries them?**

None does. With async tools (beta), the agent calls its tools through short scripts that Anthropic's servers run, but no event shows a script or its output. What you see are the tool calls themselves: a call that runs emits the same types of events as it would in any other session.

Your logger does need to handle one difference, which is ordering. Since the agent keeps working while calls run, events from its other work can land between a call and that call's result. Don't assume that a result directly follows its call.